**Is bouncing the proxy container enough after a tunnel config edit?**

Restarting just the proxy is the move to avoid on a Docker Compose host running a Claude Enterprise MCP tunnel, as it can cut off open calls. Both containers should be created again together once the files in `config/` are edited. Their service names are `mcp-proxy` for the proxy and `tunnel-client` for the tunnel client, and this command in the install's deployment directory handles them:

```bash
docker compose stop tunnel-client &&
  docker compose up -d --force-recreate mcp-proxy tunnel-client &&
  sleep 5 && docker compose logs mcp-proxy
```